**Can I read `auth_time` and `amr` from a refreshed ID token to update our "last login method" display? We use signing in with Claude.**

No, neither claim is there. With signing in with Claude (a Beta Service, so behavior can change), an ID token returned by a refresh omits four claims: `nonce`, `auth_time`, `email_verified`, and `amr`. It keeps the same `sub`, the stable identifier for the person's Claude account within your app, so you can match it to the same user record. For the time and method of authentication, use the ID token from the sign-in itself.

Two related rules apply. Don't check `nonce` on a refreshed ID token, since it has none. Also, a refresh returns an ID token only when its scopes include `openid`, so a narrower refresh without that scope gives you none.